**Lecture notes: why the second request of a tool loop has more input**

Consider a Claude Messages API exchange in which `claude-opus-5-6` calls one tool before answering. Two requests are sent, and each response includes a `usage` object that counts tokens. Anthropic's weather example reports:

| Response | `input_tokens` | `output_tokens` |
|---|---|---|
| First (tool call) | 610 | 74 |
| Second (answer) | 720 | 41 |

The rise from 610 to 720 follows from how the second request is built.

**What stays fixed.** Both requests set `"model": "claude-opus-5-6"` and `"max_tokens": 4096`, and both include the same top-level `tools` array. That array offers Claude one tool, with the `name` `"get_weather"`, the `description` `"Get the weather forecast for a city."`, and an `input_schema` of `"type": "object"`. The schema's `properties` define `"city": { "type": "string" }`, and `required` is `["city"]`. The definition is sent again in full on the second request.

**What is added.** Only `messages` differs, going from one entry to three. After the original question, the code appends an `assistant` message whose `content` is the first response's `content` array. It then appends a `user` message with the tool's output:

```json
{
  "role": "user",
  "content": [
    {
      "type": "tool_result",
      "tool_use_id": "toolu_01T1x1fJ34qAmk2tNTrN7Up6",
      "content": "Morning fog, then sun. High of 64°F, wind 15 mph."
    }
  ]
}
```

**What is billed.** The second request is billed for four things: the tool, the question, the call and the result. The first two were already present in the first request and are counted again. An estimate for this one answer has to include both responses, which adds up to 1,330 input tokens and 115 output tokens.